# Worked example: one AskUserQuestion call, field by field

`AskUserQuestion` is the built-in Claude Code tool that asks the user clarifying questions during execution. Suppose an agent built with the Python Agent SDK is setting up a project and needs to know which checks to add. The tool input might look like this:

```python
{
    "questions": [
        {
            "question": "Which checks should run on each commit?",
            "header": "Checks",
            "options": [
                {"label": "Lint", "description": "Report style problems"},
                {"label": "Unit tests", "description": "Run the fast test suite"},
                {"label": "Type check", "description": "Verify annotations"},
            ],
            "multiSelect": True,
        }
    ],
}
```

The call respects the tool's limits. It has one question where 1-4 are allowed, and three options where 2-4 are allowed. The `header`, a short chip or tag, stays within 12 characters. Setting `multiSelect` to true lets the user pick several options.

Every option pairs a `label` of 1-5 words with a `description` of what choosing it means. An option may add `preview`, content rendered when that option is focused. None does here.

The permission system populates `answers`, a mapping from question text to an answer string. If the user picks Lint and Unit tests, the value under `"Which checks should run on each commit?"` is one string of those labels joined by commas. Supplying a list such as `["Lint", "Unit tests"]` on input also works, and it is coerced to that string form.

Two optional fields remain. `annotations` is keyed by question text too, and each value can hold `preview` (the chosen option's preview content) and `notes` (the user's free-text remarks on the selection). `metadata` is analytics data such as `{"source": "remember"}`, which the user never sees.